**Background agents from `claude agents` and draft PRs**

Background agents launched from `claude agents` changed how they wrapped up in Claude Code 2.1.198 (July 1, 2026). When such an agent finished code work in a worktree, it committed the changes, pushed them and opened a draft pull request (PR). Before this release, the agent stopped to ask at that point.